**Q: Which Zoom user API calls have no plain scope, meaning one without a suffix on the end?**

Four of them, going by the granular OAuth scopes reference in the partner-built Zoom plugin in the anthropics/knowledge-work-plugins repository. These Zoom Users endpoints list only `:admin` and `:master` variants:

| Endpoint | Listed scopes |
|---|---|
| List users | `user:read:list_users:admin`, `user:read:list_users:master` |
| Create users | `user:write:user:admin`, `user:write:user:master` |
| Get user summary | `user:read:summary:admin`, `user:read:summary:master` |
| Bulk update features for users | `user:write:feature:admin`, `user:write:feature:master` |

A bare string such as `user:read:list_users` or `user:write:user` does not appear for these calls. That sets them apart from most Users endpoints, which list an unsuffixed scope alongside the two suffixed ones.